When can you tell an end customer that their Claude requests on Amazon Bedrock get zero data retention (ZDR)? Opting the AWS account in and setting its retention mode to `none` aren't enough. First your Anthropic account team has to confirm, at your request, that ZDR is on. Next, eligible end customers' traffic moves to that account, each request body carrying the user profile ID of the customer it serves. These actions make up the last setup step, "Confirm access and send traffic", and the announcement doesn't come before them.